How many identity records should a provisioning job create? That question is blocking a developer at an interior-design software company, which sells an open-ended room-planning assistant and a fabric-tagging feature on Claude Platform. The company offers Enterprise Frontier Safeguards (EFS) to its own customers, called end customers, so those records are user profiles, and each offering's classification sets the count.

If the assistant is classified as promptable, each end customer gets a single user profile. An end customer that serves Claude to its own customers gets two. If the tagging feature is classified as non-promptable, one profile marked as non-promptable can cover its end customers on Claude Platform. The exception is any end customer who must be eligible for EFS, meaning one who stores their own safety data and reviews their own Safety Cases. The job creates a separate profile for each of those.